The termination item, number 3 in the outside-counsel briefing request of the international-expansion skill in Anthropic's employment-legal plugin, asks three things. It asks what the notice requirements and severance obligations are. It asks how difficult termination is in practice, naming protected-cause standards, social-selection rules in RIFs (reductions in force) and reasonable-notice common-law exposure. Finally, it asks what documentation standard the company should establish from day one.